How Anthropic's engineering bottlenecks changed across review, ownership and hiring, and which norms were rewritten to keep shipping, is the subject of a talk by Fiona Fung, who is Leader for Engineering and Product for Claude Code and Cowork. She gives that account in a Code with Claude session titled "Running an AI-native engineering org."